**Q: Since `chat_channel:write` lets my Zoom app update a channel, it should let me change the channel's retention policy too, shouldn't it?**

No. Update a channel and Update retention policy of a channel are separate APIs, and `chat_channel:write` lists only the first. Among Zoom's classic `chat_channel` OAuth scopes, as recorded in the Zoom plugin's reference in Anthropic's knowledge-work-plugins repository, Update retention policy of a channel is listed only under `chat_channel:write:admin`.

Reading the policy is also limited to admin scopes. Get retention policy of a channel appears under `chat_channel:read:admin` and `chat_channel:write:admin`, and not under `chat_channel:read`, `chat_channel:read:member` or `chat_channel:write`.